**Which path should our gateway route so that `ant beta:agents list` gets through?**

*I maintain path-based routing rules in front of the Claude API. I added a rule for `beta:agents`, copied from the command, and it never matches.*

Match `GET /v1/agents`. That is the request the `ant` CLI makes when listing agents, and in the example trace it goes to the host `api.anthropic.com`. The `beta:` prefix is command syntax only and never appears in the path. On the wire, the beta status is expressed through a header:

```text
GET /v1/agents HTTP/1.1
Host: api.anthropic.com
Anthropic-Beta: managed-agents-2026-04-01
```

Run the command with `--debug` to see these lines on stderr. To send the CLI's requests to your gateway, override the base URL with `--base-url`.